Campaign Monitor's plugin for Claude can compare campaigns over time and explain the pattern it finds. The explanation draws on three things: subject lines, send dates and content. The plugin's listing in the Claude marketplace presents this under the heading "Work out what changed" and gives the example question "Click through has been dropping. What's driving it?"